A consultant is writing a comparison of plugins for a client who already uses Vanta. One row of his table asks which tools deal with privacy and data records, and he needs the exact names.

On claude.com, the Claude marketplace entry for the Vanta connector plugin lists seven that belong in that row. Two name privacy assessments: `createPrivacyAssessment` and `createPrivacyAssessmentVersion`. Controllers appear in `createDataController` and `createControllerProcessingActivity`, while processors appear in `createProcessorCategoryOfProcessing`. The remaining two are `createDataSubjectRequest` and `createDataInventoryCustomFields`. All seven names begin with `create`.

His table needs a footnote as well. The Vanta connector's available tools depend on the connected organization's enabled features and the user's permissions, so the client may not have every one of these.